**Does Deepline's ads skill only work with Meta? I need Google audiences too.**

It covers both. The deepline-ads-audiences skill in the Deepline plugin for Claude matches a customer list against first-party records and then creates either Google Customer Match audiences or Meta Custom Audiences. There is one Meta-specific option: the skill can also replace an existing Meta audience. For your Google needs, the listed capability is creating a Customer Match audience from the matched list.